**I administer a third-party deployment of Claude Desktop. Which version first handled the Fable models, and does it cover Mythos too?**

Support arrived in Claude Desktop v1.11847.5 on 2026-06-09. For third-party (3P) deployments, that release added support for the Fable model family. It also added support for Mythos, with a condition attached: Mythos was supported only where your organization has access to it. Installing the update therefore prepared the app for both, but using Mythos still depended on your organization's own access. If you plan to use either one in a 3P deployment, v1.11847.5 is the release that introduced them.